After a rebrand, a fintech startup moved its identity provider to a new domain, and the tokens it signs now name a different address as their origin. Backend developer Luis has to tell Anthropic about the move.

He sets `issuer_url` through the Claude API's Update Federation Issuer endpoint, `POST /v1/organizations/federation_issuers/{federation_issuer_id}`, using an OAuth access token with the `org:admin` scope. On a federation issuer, the record of a trusted external OIDC provider, `issuer_url` replaces the `iss` claim value to match against.

```json
{"issuer_url": "https://id.example.com"}
```

The change can have a second effect. For a discovery-mode issuer without a `discovery_base`, `issuer_url` is also the URL from which Anthropic fetches the OIDC discovery document and signing keys. Changing it then repoints the JWKS source to the new address as well.